# Workflows On or Off: Four Managed Agents Setups Compared

In Claude Managed Agents (beta), the `multiagent` block of an agent config holds two settings that are easy to confuse. `subagents` defines the roster of agents a coordinator can delegate to, and `workflows` turns dynamic workflows on or off. A workflow run handles work with many pieces better than a roster does.

| Setup | Delegation | Workflows |
|---|---|---|
| Agent that processes many files, records or sources and summarizes them | Roster | On, with a `system` line on when to start a run |
| One-question-at-a-time agent whose question needs many files read | Copies of itself | Off, with no run sentence in `system` |
| Same agent, where a question spans hundreds of documents | Copies of itself | On |
| Team of helpers or specialists that the user asked for | The team | On, even for one item at a time |

**Row one** is the standard case. Independent pieces, or one piece with enough reading to fill a context, favor a multiagent session over a long single-threaded loop, and such an agent gets workflows as well.

**Row two** is the narrow exception. An agent that answers questions singly does not add agents to redo or grade its answer, but it may share out the reading for one question:

```python
multiagent={"type": "multiagent_20261001",
            "subagents": {"type": "enabled", "predefined_agents": [{"type": "self"}]},
            "workflows": {"type": "disabled"}}
```

This fragment is an argument to `client.beta.agents.create` in the Python SDK.

**Row three** differs from row two in scale alone. Hundreds of documents is the only condition under which such a question keeps workflows enabled.

**Row four** marks the edge of the exception. Disabling workflows is for a single agent handing a question's reading to itself, and a requested team does not fit that description.